Pushed authorization requests for signing in with Claude (beta) go to `https://auth.claude.com/v1/oauth/par`, a URL that the discovery document lists under `pushed_authorization_request_endpoint`. Token requests go to `https://auth.claude.com/v1/oauth/token`, listed as `token_endpoint`. The authorization URL is built on `https://auth.claude.com/oauth/authorize`, whose field name is `authorization_endpoint`. All three are on `auth.claude.com`, although the discovery document itself is served from `identity.anthropic.com`.